The nightly dashboard of a construction-bid estimator lumps every token renewal problem into one red "failed" label. Its contractors pay through Linked billing (Claude Platform OAuth, beta), and Anthropic's Python sample function `refresh_connection()` already separates the endings:

```python
try:
    access_token, expires_at = refresh_connection(connection_id)
except RefreshOnHoldError:
    ...  # never send this refresh token again
except httpx2.HTTPStatusError:
    ...  # refused, token still usable
except (httpx2.ConnectError, httpx2.ConnectTimeout):
    ...  # first request never connected
```

Success returns the access token and its expiry in Unix seconds. `httpx2.HTTPStatusError` marks a refusal that kept the refresh token: wait after a `429` or a `503` refusal, or fix the cause of another `4xx`, then send again. The two connect errors are re-raised when the token never left the process, so a later attempt is safe. `RefreshOnHoldError` may be logged or alerted on, but catching it to retry risks ending the contractor's link.